Before each committee meeting, Grace, who supports a university endowment, needs two things: detailed numbers that analysts can inspect and a short set of slides for trustees. She is unsure which to automate first.

The portfolio analysis workflow in the Claude Cookbook notebook "Claude Skills for financial applications" runs in two steps using Anthropic's document skills from Python. First the Excel skill builds a portfolio analytics workbook, which serves as the foundation for the investment recommendations. Then the PowerPoint skill builds an investment committee presentation that distills the findings into a concise, visual format for decision-makers. Each step passes its own prompt with its own skills list:

```python
# Step 1: analytics workbook
[{"type": "anthropic", "skill_id": "xlsx", "version": "latest"}]
# Step 2: committee presentation
[{"type": "anthropic", "skill_id": "pptx", "version": "latest"}]
```

The notebook uses `claude-sonnet-5-5` and requires Anthropic's Python SDK 2.0.0 or later.